**Why does my coworker on the same Team plan have a bigger Agent SDK credit?**

*We're both on our company's Claude Team plan, so I assumed we'd get identical monthly credit for the Agent SDK. Hers is larger than mine. Is something wrong?*

The Team plan sets the amount by seat type, so two colleagues can have different credits. A Standard seat comes with a $20 monthly Agent SDK credit, and a Premium seat comes with $100. If you see $20 and she sees $100, you hold a Standard seat and she holds a Premium one. The credit, available starting June 15, 2026, covers Claude Agent SDK usage. It belongs to each individual account, so she can't transfer part of hers to you.